Opening a Claude Code plugin, you may find loose Markdown files sitting side by side in one folder rather than in per-skill subdirectories. Those flat files are the older way of writing skills, and their folder is `commands/`. Anyone starting a plugin today should put skills in `skills/`, creating a `<name>/SKILL.md` directory for each one, instead of adding files to `commands/`.